The address `mcp.anry.io` is where one Claude marketplace plugin's connector connects. That connector comes packaged with a second item, a component called `anry-bootstrap`. Together the two are what the listing shows as included in a plugin that gives Claude a link to a user's website and ads. Both the connector and the plugin are named Anry, and Flowganise Pty Ltd makes the plugin.